A developer of a meeting-summary tool wants summaries from Claude Opus 5.5 on the Claude API to finish sooner. Reviewing the change, a colleague asks whether quicker output means a different endpoint with different data handling.

It does not. Fast mode, turned on with `speed: "fast"`, uses the same Messages API endpoint with faster inference, giving up to 2.5x higher output tokens per second at premium pricing. It is eligible for zero data retention (ZDR), and ZDR applies regardless of the speed setting, so fast and standard requests stand on the same footing. One condition comes with that eligibility: restrictions apply to Covered Models.

The change in Python is a single added argument:

```python
client = anthropic.Anthropic()

response = client.messages.create(
    model="claude-opus-5-5",
    max_tokens=1024,
    speed="fast",
    messages=[{"role": "user", "content": "Summarize: we agreed to ship Friday."}],
)

print(response.usage.speed)  # "fast" or "standard"
```